commerce-builder is a Claude Code plugin that scaffolds a commerce agent on the packages of anthropics/commerce-agents, working against a developer's own systems. It can also review an agent that the developer already has. The repository has to be cloned first, because the plugin reads it as its reference. Installation takes two commands:

```bash
claude plugin marketplace add anthropics/commerce-agents
claude plugin install commerce-builder@claude-commerce-agents
```